**Side by side: creating versus updating an MCP OAuth credential (Claude Managed Agents, Java)**

Both operations act on a credential stored in a vault, the Managed Agents object that holds auth for MCP (Model Context Protocol) servers. Both are methods of `client.beta().vaults().credentials()`. They differ in their arguments and in every builder class.

| | `create` | `update` |
|---|---|---|
| Purpose | Add a credential to a vault | Rotate one, for example after a token refresh |
| First argument | `vault.id()` | `credential.id()` |
| Vault ID given as | The first argument | `.vaultId(vault.id())` in the builder |
| Params class | `CredentialCreateParams` | `CredentialUpdateParams` |
| `auth` class | `BetaManagedAgentsMcpOAuthCreateParams` | `BetaManagedAgentsMcpOAuthUpdateParams` |
| `auth` fields set | `mcpServerUrl`, `accessToken`, `expiresAt`, `refresh` | `accessToken`, `expiresAt`, `refresh` |
| `refresh` class | `BetaManagedAgentsMcpOAuthRefreshParams` | `BetaManagedAgentsMcpOAuthRefreshUpdateParams` |
| `refresh` fields set | `tokenEndpoint`, `clientId`, `scope`, `refreshToken`, client secret | `refreshToken` |

Creation is the fuller call. It gives the credential a `displayName` such as `"Alice's Slack"`, names the server it belongs to (`https://mcp.slack.com/mcp`, for example), and carries the complete refresh settings. The client secret is supplied through `clientSecretPostTokenEndpointAuth(...)`:

```java
var refresh = BetaManagedAgentsMcpOAuthRefreshParams.builder()
    .tokenEndpoint("https://slack.com/api/oauth.v2.access")
    .clientId("1234567890.0987654321")
    .scope("channels:read chat:write")
    .refreshToken("xoxe-1-...")
    .clientSecretPostTokenEndpointAuth("abc123...")
    .build();
```

At rotation time, the refresh block shrinks to the replacement token:

```java
var refreshUpdate = BetaManagedAgentsMcpOAuthRefreshUpdateParams.builder()
    .refreshToken("xoxe-1-new-...")
    .build();
```

Because `update` needs both identifiers, an application that plans to rotate tokens keeps the credential ID returned by `create` along with the ID of its vault.